Teachers at a network of tutoring centers write small plugins and hand them to colleagues. A developer wants a "recently passed along" panel, filters the event stream for names starting with `claude_plugin_`, and finds nothing about these hand-offs.

The filter is hiding them. When a member of a Claude Enterprise organization gives a share of their plugin in claude.ai, the Compliance API Activity Feed records `role_assignment_granted`. When the share is withdrawn there, it records `role_assignment_revoked`. Adding both names to the filter supplies the panel with grants and withdrawals.

For the current list of people a member has shared a plugin with, the Plugins API offers `GET /v1/organizations/plugins/{plugin_id}/shares`. Shares are read-only in that API, so the panel can display them but cannot give or withdraw one.